**Can Anthropic's Go SDK talk to Claude on Amazon Bedrock, or am I stuck with an AWS SDK?**

Anthropic's Go SDK supports Bedrock through its `bedrock` package. Pass `bedrock.WithLoadDefaultConfig` to `anthropic.NewClient`, and the client uses the default AWS credential provider chain. This excerpt calls Claude Opus 4.6:

```go
import (
	"context"
	"fmt"

	"github.com/anthropics/anthropic-sdk-go"
	"github.com/anthropics/anthropic-sdk-go/bedrock"
)
// ...
	client := anthropic.NewClient(
		bedrock.WithLoadDefaultConfig(context.Background()),
	)

	message, err := client.Messages.New(context.Background(), anthropic.MessageNewParams{
		Model:     "global.anthropic.claude-opus-4-6-v1",
		MaxTokens: 256,
		Messages: []anthropic.MessageParam{
			anthropic.NewUserMessage(anthropic.NewTextBlock("Hello, world")),
		},
	})
	if err != nil {
		panic(err)
	}
	fmt.Println(message.Content)
```

For models numbered 4.6 or lower, pin an SDK version that predates the `2026-10-21` API version default, since those models don't support that API version on Bedrock.